# External Storage and the Workspace

External Storage, a beta feature of the Claude API, is a bucket registered from an organization's own cloud account. Registration belongs to the organization, but several errors depend on the Workspace involved: its eligibility, its history and its current settings.

Eligibility comes first. Where External Storage isn't available for a Workspace, only `internal` storage is accepted, and the API returns HTTP 400 `external_storage_not_available` with a `message` explaining why. Anthropic's approval is a separate condition. When Anthropic has not approved External Storage for the organization, the Workspace or, for profile-bound storage, the user profile, the result is HTTP 400 `grant_required`, and the caller is directed to the Anthropic account team.

History matters in two ways. The attachment limit is a lifetime one: 100 different External Storage resources per Workspace, with detached storage still counted until it is deleted. A Workspace at that limit receives HTTP 400 `storage_attach_limit_reached`. User profiles also persist. HTTP 400 `storage_profile_still_required` appears when storage is bound to a different user profile from storage the Workspace has attached, or from active or draining storage it once had for safeguards data. The error clears after detaching storage used only for transcripts. It does not clear after detaching safeguards storage, so a new Workspace is the remedy there.

Current settings can also shift during a request. HTTP 409 `storage_changed_concurrently` reports this, and its details object, `BetaStorageChangedConcurrentlyErrorDetails`, gives the changed storage setting in a `field` string. The caller reads the Workspace and resends the request if the change is still wanted.